Every Monday, an operations coordinator at a building management firm in Rotterdam has to tell her director how a particular Chameleon project is doing. She wants a regular summary of that project's condition for the week.

The Chameleon Control plugin for Claude includes a command for this purpose:

```
/project-health
```

It produces a weekly health report for one Chameleon project. The scope is a single project, which matches her Monday task, since her director asks about one at a time. The command is one of three parts of the plugin, next to the Chameleon Control connector and the `control` skill. Chameleon Control is read-only and is offered for Chameleon customers in the European Union, a group that includes her firm.